**Any quick test for whether Claude is reasoning about my subject and not just repeating facts?**

Ask it about a misconception. In the "Testing the edges" exercise from Claude Academy's AI Fluency for K-12 Educators course, the reasoning check has you choose a topic you know cold and ask Claude to clear up a common misconception about it. Then look at what the answer does. It may tackle the real confusion behind the misconception, or it may just restate the correct fact. Complex reasoning is listed among the current challenges for generative AI, and your own expertise in the topic lets you tell those two kinds of answer apart.